**Q: I work in accounting, not engineering. Did Claude change anything for teams like mine at League?**

Yes. Signy Roland, AVP of AI Transformation at the healthcare software company League, called the finance team the clearest example of the change for people who don't write code. That team now has more than 60 automated processes for month-end, quarter-end and payroll, all work that used to be handled manually.

Roland said non-coding teams went from AI telling them how to do something to AI just doing it. The earlier tools League had tried could set up the plan or say which formula to use in a spreadsheet. In Roland's words, "Doing the work itself was the part only Claude unlocked."